One added field and no other edits is the rule for attributing a request to an end customer by hand with an earlier SDK on Amazon Bedrock `bedrock-runtime`. The field is `user_profile_id`. The rest stays as is because the body's `model`, plus `stream: true` on streaming calls, determines the URL the SDK constructs. Rust adds the field through `.extra_field()`, Go through `option.WithJSONSet()`, Java through `.putAdditionalBodyProperty()`, PHP through `extraBodyParams`, and Ruby through `request_options: {extra_body: {...}}`. Each is that language's form of `extra_body`.